# Admin checklist: billing and organization problems in PR Steward

This checklist is for Owners and Claude Ship admins of a Claude organization that uses PR Steward, the Claude Code feature that watches GitHub pull requests. Work from the comment that developers report.

- [ ] **Billing isn't set up.** For `PR Steward hasn't started: billing for PR Steward isn't set up`, choose any repository where PR Steward is on and switch its **Steward** setting to another option than **Off**. You can revert the setting immediately. An Owner or a Claude Ship admin can do this.

- [ ] **The repository belongs to several organizations.** For `this repository has PR Steward enabled in more than one Claude workspace`, the Owners or Claude Ship admins leave the repository in one Claude organization and remove it from the others.

- [ ] **Extra usage is gone before a start.** For `PR Steward hasn't started: your organization has no extra usage available`, an Owner opens **Organization settings > Usage** and adds usage credits or raises the spend limit. Tell developers who had asked PR Steward to start that they must ask again. Where nobody had asked, it starts at the next push. Pull requests from bots need a `@claude steward` comment instead.

- [ ] **Work paused midway.** For `PR Steward is paused on this pull request`, read the rest of the comment. It says whether usage credits ran out while PR Steward was working or billing setup is unfinished. An Owner adds credits or raises the spend limit in the first case, and finishes billing setup as the comment describes in the second. PR Steward resumes at the next push or comment on that pull request.